**My `while` loop that feeds tool results back to Claude keeps growing. Is there something in Anthropic's SDKs that could replace it?**

Yes, the tool runner. It is a beta feature of Anthropic's client SDKs, and it takes over three jobs: the agentic loop (the repeated exchange in which Claude calls a tool, receives the result and continues), error wrapping, and type safety. You define your tools with the SDK's helpers and hand them to the runner. From then on you no longer write code to handle tool calls, tool results or conversation management.

Check one thing before deleting your loop. If it contains human-in-the-loop approval, custom logging or conditional execution of tools, keep it, because the manual loop is the right choice for those needs.